For a broad audience, an oncall week can be summarized on a single screen, organized by service instead of by category. The top line counts pages, high-urgency pages, incidents and items open, and each service then gets one line. The summary ends in this form:

```
Carried forward: `<n>` items, `<r>` resolved this week. Full report: `<link>`.
```

This format is the compact variant, called the weekly digest, in the template of the `oncall-handoff` skill that Anthropic ships in its claude-tag-oncall plugin.